A science journalist uses a research agent for a long feature. Partway through, one side question needs its own deep search, and she would rather it not clutter the main line of work. She asks her newsroom's developer whether the agent can split that piece off.

Subagents do this. As Anthropic's April 2026 agent harness article describes them, they let Claude fork into a fresh context window to isolate work on a specific task. The article said Claude is getting better at knowing when to do so, and it listed subagents among the ways Claude can manage its own context.

Anthropic also gave a measurement. On BrowseComp, a benchmark that tests the ability of agents to browse the web, the ability to spawn subagents improved results for Opus 4.6 by 2.8% over the best single-agent runs.